**My Skill works on Claude Opus. Do I need to retest on Claude Haiku?**

*I figured an Agent Skill is just instructions, so it should perform identically whichever Claude model reads it.*

Yes, retest it. A Skill acts as an addition to a model, so how well it works depends on the model underneath. Test it with every model you plan to use it with.

Your pairing is a typical case: instructions that work perfectly for Claude Opus might need more detail for Claude Haiku. A good result on one doesn't establish the result on the other. If the same Skill will run across several models, aim for one set of instructions that works well with all of them.